**Minimal server-side fallback call in Python**

Server-side fallback (beta, Claude Messages API) needs only a few lines in the Python SDK. Setting `fallbacks="default"` retries a refused request on the model that Anthropic recommends for the refusal's category, and `response.model` reveals which model answered.

```python
client = anthropic.Anthropic()

response = client.beta.messages.create(
    model="claude-opus-5-6",
    max_tokens=1024,
    fallbacks="default",
    messages=[{"role": "user", "content": "How do I prevent buffer overflows in C?"}],
    betas=["server-side-fallback-2026-07-01"],
)
print(response.model)
```

A refusal in a category that has no recommended model is returned as a refusal.